# Briefing: Debt and Equity Links in the 3-statement-model Skill

**Subject.** The 3-statement-model skill, part of the model-builder agent plugin in Anthropic's GitHub repository anthropics/financial-services, has a formula reference at `references/formulas.md`. This briefing covers how it connects funding across the balance sheet and cash flow statement.

**On the balance sheet.** The debt schedule feeds two lines: the Current Portion of Debt and Long-Term Debt. The first is a current liability, together with Accounts Payable from the working capital schedule. Equity is made up of Common Stock and Retained Earnings, with Retained Earnings supplied by its own schedule. Assets - Liabilities - Equity must come to 0.

**On the cash flow statement.** Cash from financing (CFF) has four lines:

```
CASH FROM FINANCING (CFF)
  + Debt Issuance (LINK: Debt)
  - Debt Repayment (LINK: Debt)
  + Equity Issuance (LINK: BS Common Stock/APIC)
  - Dividends (LINK: RE schedule)
  = CFF
```

BS stands for balance sheet, APIC for additional paid-in capital and RE for retained earnings. Cash from investing (CFI) is shorter, consisting only of minus CapEx, which links to the depreciation and amortization (D&A) schedule.

**Route back to cash.** CFF and CFI are summed with cash from operations (CFO) to give Net Change in Cash. That change, added to Beginning Cash, is Ending Cash, the figure that links to the balance sheet's Cash line.

**Equity checks.** Two differences must each equal 0. The Equity Raise Tie-Out takes the change in Common Stock/APIC on the balance sheet and subtracts Equity Issuance in CFF. The Year 0 Equity Tie-Out takes Equity Raised in Year 0 and subtracts Beginning Equity in Year 1.